**Q: What kind of work is Claude Opus 5.6 actually meant for? And can it draw diagrams as image files for me?**

A: No on the image files. Claude Opus 5.6 takes text and images as input, but its output is text only. It can look at a diagram you send, and whatever it returns will be text.

As for the work it suits, the typical uses are:

- autonomous coding agents that run for multiple hours
- large-scale refactoring
- complex systems engineering
- vision-heavy workflows
- computer use

These follow from its design focus on long-running agentic coding and knowledge work. "Vision-heavy" here refers to what Claude Opus 5.6 reads, since images are supported on the input side alone.